Last week Dana, an automation engineer, wrote a check that inspected a helper agent's formatted result and blocked it when fields were missing. After the next update, the check no longer works. She had relied on a change in Claude Code 2.1.353 that let `SubagentStop` hooks block structured output or read it in `last_assistant_message`. Claude Code 2.1.354 reverted that change, so a `SubagentStop` hook can no longer do either of those things with structured output.

The replacement that Claude Code's changelog names is a `PreToolUse` hook on `StructuredOutput`. Dana's fix is therefore to move her check out of the `SubagentStop` hook and into a `PreToolUse` hook on `StructuredOutput`.